**Getting the URL or QR code again, or cutting remote access**

Suppose an interactive Claude Code terminal session is already connected through Remote Control and you need its URL or a QR code to join from a phone or another computer. Or suppose you want to stop remote access without ending your local work. One command handles both needs:

```text
/remote-control
```

When a connection already exists in the terminal session, this command brings up the Remote Control status panel. There you can read the URL, scan the QR code, or disconnect while the session on your machine continues.